`BotDelegate`, the delegate class in the Zoom plugin's Linux example for the Zoom Video SDK, fills in the remaining required `IZoomVideoSDKDelegate` callbacks as minimal stubs with empty bodies, written `override {}`. The stubs cover sharing, live streaming, cloud recording, chat, the command channel, live transcription, phone invites, camera control, proxy, SSL certificates, multi-camera streams, network status and canvas subscription failures.

```cpp
// Minimal stubs for required callbacks
virtual void onHostAskUnmute() override {}
virtual void onInviteByPhoneStatus(PhoneStatus, PhoneFailedReason) override {}
virtual void onCameraControlRequestResult(IZoomVideoSDKUser*, bool) override {}
```